A museum is digitizing its catalog and wants Claude to write alt text for every archived record. Nobody reads the results until the weekly website update, yet the developer sends each record as an ordinary request at full price.

Batch processing on Claude Platform fits this job. It costs 50% less and does not lower output quality, which is why it counts as a free win and not a tradeoff against intelligence. What it gives up is latency: it suits only work that can wait up to 24 hours.

The catalog run has days of slack, so the developer moves it to batch processing. The museum's lobby kiosk, where a visitor types a question and waits for Claude's answer, cannot tolerate that delay and stays on regular requests.